**Environment information in the content-rich prompt example**

The content-rich prompt example, a sample debugging request for Claude Code in Anthropic's guide "Scaling agentic coding across your organization", describes its environment precisely. It names the operating system as macOS Sonoma 14.2.1, Node.js as v18.17.1, npm as 9.8.1, the framework as Express.js v4.18.2 and the database as PostgreSQL 15.3. Four key dependencies follow with their version ranges:

```
jsonwebtoken: ^9.0.2
bcryptjs: ^2.4.3
pg: ^8.11.3
express-rate-limit: ^6.10.0
```